**Credential kind** in the Enterprise Admin Console offers three workable choices for connecting Claude Desktop on 3P to Claude Platform on AWS. **Interactive sign-in** means AWS sign-in through IAM Identity Center, **Cloud vendor profile** means a named AWS profile on each device, and **Helper script** means a script on each device that prints the key. A static API key isn't among them, because the console doesn't store API keys. Fill in the connection fields that belong to the method you pick.